Before trying an email automation demo, a hobbyist programmer wants to know which tools its skill for writing mail-handling scripts lists for Claude. The answer sits at the top of the skill file.

The listener-creator skill in Anthropic's Email Agent Demo begins with frontmatter, the metadata block between `---` lines, and that block includes:

```yaml
name: listener-creator
allowed-tools: Write, Edit, Read, Glob
```

The `allowed-tools` line names four tools: Write, Edit, Read and Glob. The skill's job is to create listeners, TypeScript files in `agent/custom_scripts/listeners/` that monitor email events and run custom logic when conditions are met. She can confirm the line herself in `email-agent/agent/.claude/skills/listener-creator/SKILL.md` in the claude-agent-sdk-demos repository.